**Can I run just one or two StockPilot evals instead of the whole set?**

Yes, with the `--task` flag. In the StockPilot workshop (Code with Claude 2026, Workshop W5), the full suite against the starter agent has 12 tasks and takes about 5-8 minutes. Passing one task ID runs a single task, and a comma-separated list runs a subset. A separate `--compare` form compares the before agent, which is the original one, against the starter agent.

```bash
uv run evals --agent starter                   # full suite
uv run evals --agent starter --task F3         # one task
uv run evals --agent starter --task F1,F2,F3   # a subset
uv run evals --compare starter                 # before vs starter
```